**Defining staleness in a Claude Tag digest prompt**

A Claude Tag digest prompt, the Slack message that asks `@Claude` for a project digest, works better when it defines stale work with a number. The phrase "hasn't been touched in three days" is an example. With a concrete threshold in the prompt, stalled work surfaces itself in the digest rather than depending on someone's sense of what counts as stale.

```text
@Claude every weekday at 5pm, post a project digest: what moved today, what's blocked, and what hasn't been touched in three days.
```